# Design note: a log triage agent built on programmatic tool calling

**Goal.** An agent on the Claude API, using `claude-opus-5-5`, inspects logs from many servers and reports errors.

**Choice.** The agent uses programmatic tool calling, in which Claude writes code that calls our tools inside a code execution container (version `code_execution_20260120` or later). The task matches two strong-fit patterns: fan-out over many items, and large results that can be filtered, aggregated or summarized before reaching the context. The third pattern, agentic search and retrieval with iterative queries and result filtering, does not apply here.

A container script for one server could look like this Python, where `fetch_logs` is our custom tool:

```python
server_id = "srv-01"
log_text = await fetch_logs({"server_id": server_id})
errors = [line for line in log_text.splitlines() if "ERROR" in line]
print(f"Found {len(errors)} errors")
for error in errors[-10:]:  # Only return last 10 errors
    print(error)
```

**Token effect.** Only the printed output enters Claude's context, the filtering spends no model tokens, and a loop over servers runs in one execution instead of many turns. For scale, 10 direct tool calls use roughly 10 times the tokens of 10 programmatic calls that return a summary.

**Rate limits.** Calls from code face the same limits as regular tool calls, and each is counted individually. A loop over 20 servers counts as 20 calls.

**Tool output.** Since code parses the results, the tool description must document the format in detail, including JSON structure and field types where JSON is returned. Structured, machine-readable output works best, and responses should hold only necessary data.

**Risk.** Results arrive as strings that may contain code or executable commands. Log lines can include user input, so we validate them against code injection in case any output gets interpreted or run.